**Q: A colleague told me I can peek at a BigQuery table's rows without paying for a query. That sounds too good to be true. Is it?**

Your colleague is right. The method is `tabledata.list`, and the bigquery plugin's REST reference in `anthropics/claude-tag-plugins` describes it as reading rows in storage order with no query cost:

```
GET /projects/{p}/datasets/{d}/tables/{t}/data
```

The placeholders `{p}`, `{d}` and `{t}` are the project, dataset and table. The call accepts four parameters: `maxResults`, `pageToken`, `startIndex` and `selectedFields`. One restriction applies when you move through the rows: use either `pageToken` or `startIndex`, not both in the same request. Keep in mind that rows arrive in the order in which they are stored.